Locating a Consilio matter from only a client name or an alpha-code, seeing which workspaces the matter contains, and searching the full text of documents are three tasks that can be handed to Claude in conversation. What makes them possible is Aurora, the read-only Consilio connector in the Claude marketplace. With Aurora added, the user asks for the matter, the workspace list or the document search, and Claude carries out the lookup against Consilio data.